Omar keeps books for two businesses in QuickBooks, a food truck and a catering company. He has just added the Intuit QuickBooks plugin to Claude and is puzzled that installation never asked which business he meant or what Claude may touch.

Those questions come later. The QuickBooks account is connected the first time the plugin is used. When Claude asks Omar to connect QuickBooks, he signs in with his Intuit account. Next he chooses the company he wants to use with Claude, in his case the catering company. Finally he selects the permissions he wants to grant.

His sister, who is opening a flower stall and has never used QuickBooks, has a different starting point: someone new to QuickBooks can ask Claude to help create an account. The plugin is available in the United States on web and desktop.